An S3 bucket to hold the data, a KMS key to encrypt it, and IAM roles that give Anthropic access: these are the AWS resources a team creates so that a Claude workspace's Sealed Safety Data is kept in the team's own account. The team can build each resource with its own tooling, or let one CloudFormation or Terraform file create the whole set. The feature these resources serve is customer-owned storage on Amazon S3, offered under the Enterprise Frontier Safeguards beta.